**Q: In dollars, how much worse is editing the system prompt than sending a system message mid-chat on Claude?**

Roughly 25 to 50 times worse per request in Anthropic's October 2026 Messages API test. Adding 25 tokens to a cached 101,000-token conversation (5-minute cache, adaptive thinking, no tools) gave these prompt-side costs for one request at list prices:

| Model | System prompt edit | Mid-conversation system message |
| --- | --- | --- |
| Claude Fable 5.1 | $1.26 | $0.026 |
| Claude Opus 5.5 | $0.50 | $0.020 |
| Claude Sonnet 5.5 | $0.25 | $0.010 |

The edit rewrote the whole cache, while the message wrote only its own text. On the Claude API, the edit can also fail with a 400 error on these models when an earlier thinking block is sent back.